A Go developer at a car-rental chain wants a guard in his cleanup job: skip any Slack channel where clearing Claude's data would bring Claude back to life. He has been guessing from a hand-kept list.

The Claude Tag API (beta, Claude Enterprise organizations only) can answer directly. A removed channel inherits whether Claude is on, so he calls List Slack Workspaces with `include_inherited` set to `true` and finds the channel's workspace. The parameter is `IncludeInherited` in Go and C#, and `includeInherited` in Java and PHP. He then reads the workspace's `enabled` setting, spelled `Enabled` in Go and C#. If it's `true`, removal would turn Claude back on, so a channel where Claude must stay off gets kept.

The check falls short for a channel shared across an Enterprise Grid. Such a channel should be kept, with Claude limited in it.